The "Quality Control Checklist for Initiation Reports" is an asset file of the initiating-coverage skill, part of the equity-research vertical plugin in Anthropic's GitHub repository anthropics/financial-services. It sits at `plugins/vertical-plugins/equity-research/skills/initiating-coverage/assets/quality-checklist.md`. Its opening instruction reads: "Before delivering an initiation report, verify all items below are complete." Claude is meant to work through every item before handing over an initiation report, the research report that opens coverage of a company.